**Changing a Workspace's settings from the command line**

To rename, recolor or retag a Workspace on the Claude API, send a JSON body to that Workspace's URL at `api.anthropic.com` with the API key as a bearer token. The body below goes further and attaches an encryption key configuration (`ekey_` ID, which requires CMEK to be enabled for the organization) and a user profile (`uprof_` ID). Both attachments are permanent: they cannot later be swapped or removed.

```bash
curl https://api.anthropic.com/v1/organizations/workspaces/$WORKSPACE_ID \
    -H 'Content-Type: application/json' \
    -H 'anthropic-version: 2026-10-21' \
    -H "Authorization: Bearer $ANTHROPIC_API_KEY" \
    -d '{
          "display_color": "#6C5BB9",
          "external_key_id": "ekey_01SDCCSbTxrXDpWc1phhtcfK",
          "name": "Workspace Name",
          "tags": {"env": "prod", "team": "platform"},
          "user_profile_id": "uprof_01SDCCSbTxrXDpWc1phhtcfK"
        }'
```

This request calls the beta Update Workspace endpoint.